For local recording of a Zoom webinar, the relevant API is Get a webinar's join token for local recording, and two classic OAuth scopes list it. They differ in whose token information an app may view. For a user, the scope is `webinar_token:read:local_recording`; for an account's users, it is `webinar_token:read:admin:local_recording`. The partner-built Zoom plugin's oauth skill, in Anthropic's knowledge-work-plugins repository, describes the two this way.